One of a hedge fund analyst's companies reports results after the close, and his portfolio manager wants a view before trading starts the next morning. Anthropic's guide "The AI investment firm" describes a workflow with Claude for earnings night. A scheduled agent reads the release, the transcript and the filings through connectors, the links that let it pull data. It compares the results with consensus, the market's collective estimates, and with the team's own model. It then updates the model and drafts a first-take note, an initial written reaction to the results. The analyst starts the day with a marked-up model and a note to edit. The guide presents the note as a draft for the analyst to review before the market opens.